A new workspace is being created for a chess-coaching app, and the developer hoped to reuse an older storage connection that is still listed in the Claude Console. A teammate started removing that connection earlier, and its label now reads **Deleting**.

It can't be reused. In Enterprise Frontier Safeguards (EFS), a beta feature on Claude Platform, a storage destination is the Console's entry for a customer-owned bucket. **Deleting** means Anthropic is finishing a delete of that destination, and the organization can't use it. The rule is the same for Amazon S3 and Google Cloud Storage.

The developer should choose a different destination, such as one marked **Ready**, which has passed **Test setup** and has no workspace using it. For Amazon S3 buckets, a script can spot the unusable state through the Admin API: `status.type` is `draining` and `removal_started` is `true`.